**Only Claude Haiku 4.5 for one team's role: trust policy or permissions policy?**

*I started editing the trust policy and can't see where a model would go.*

The model restriction belongs in the permissions policy. With an IAM assumed role for Claude in Amazon Bedrock, the two policies do different jobs. The trust policy names the identity provider (SAML, OIDC or AWS Identity Center) that people authenticate through. The permissions policy decides which models the role can call.

To scope the role, grant `bedrock-mantle:CreateInference` only on the model ARNs that you want to allow. For your team, that means granting the action on the ARN for Claude Haiku 4.5 and leaving the other Claude models' ARNs out of the grant.